Hiding a panel on the page is not the only guard on staff actions in the claude-cookbooks sample shop: the staff panel shows only to staff and admins, and the server still checks each action. Those two roles may read any order and are the only ones allowed to refund, import, or export data about more than one customer. Customers are limited to reading their own orders. These access rules are in the `RULES.md` file of tinyshop, in Anthropic's claude-cookbooks repository.